Fatima was just accepted into the Model Context Protocol (MCP) GitHub organization. She has two practical questions: what is now expected of her, and why she can't find a web page with her name among the other accepted people.

Her role on the MCP Contributor Ladder is Member, and it has three duties. She must respond to issues and pull requests assigned to her, help onboard new contributors when she can, and follow the Code of Conduct.

As for her name, no separate list of Members is published. The roster is the set of member lists in the `modelcontextprotocol/access` repository on GitHub:

```
https://github.com/modelcontextprotocol/access
```

That repository is where Fatima, or anyone else, checks who holds Member status.